**Custom instructions across Claude Tag scopes**

Custom instructions for Claude Tag, Claude working in a team's Slack channels, can be written at three scopes, and they concatenate top-down. The instructions from the Slack page, which is the organization-wide root, come first. The workspace's instructions follow, and the channel's come last. A channel's instructions therefore add to what is set above it.